**Running `BetaLocalFilesystemMemoryTool` with the Python tool runner**

`BetaLocalFilesystemMemoryTool`, imported from `anthropic.tools`, serves the Claude API memory tool from a local folder set by `base_path`. Pass the object itself in `tools` to the tool runner, which handles the tool-use loop and lives in the Python SDK's beta namespace.

```python
import anthropic
from anthropic.tools import BetaLocalFilesystemMemoryTool

client = anthropic.Anthropic()
memory = BetaLocalFilesystemMemoryTool(base_path="./memory")

runner = client.beta.messages.tool_runner(
    model="claude-opus-5-6",
    max_tokens=1024,
    messages=[{"role": "user", "content": "Remember that the release branch is cut on Fridays."}],
    tools=[memory],
)

final_message = runner.until_done()
print(final_message.content)
```

`runner.until_done()` returns the final message.